Four features don't combine with `fallbacks`, the field that enables the Claude API's server-side fallback beta. Batch processing doesn't accept it. Token counting doesn't either, so count using each model's ID. A fallback credit token can't share a request with it, though a refusal may still hand back a token. Client-side fallback conflicts at the SDK level: the SDK raises an error, and the fix is a client with no middleware.